Revising one part of the practice profile, the setup file of Anthropic's litigation-legal plugin, does not require repeating the whole interview. Naming the part after `--redo` limits the re-interview to it:

```
/cold-start-interview --redo <section>
```

A plain request also works: after a user says something like "change my escalation threshold to Y" or "update my playbook to prefer X", the relevant skill will write the change. Users are told of both options by the plugin's `cold-start-interview` skill in the claude-for-legal GitHub repository.